**My Claude agent only runs four or five turns. Worth adding compaction?**

Probably not. Server-side context editing, server-side compaction, and a client-side prune at natural boundaries are all levers for one problem: bulky results piling up across a long Claude agent loop. Skip them when loops are short, and skip them when the content you would clear is still needed later. They also carry a cost, since every edit breaks the prompt cache from that point onward. If your loops grow long and old results become dead weight, revisit the choice. Gate the client-side option on whether the model runs the preserved-thinking check, because on models that do, editing earlier turns from the client also invalidates later thinking.